A `failed` status for a region's customer-managed encryption key (CMEK), in the Claude API's beta Google-managed data controls for Claude on Google Cloud's Agent Platform, means the region stopped retrying validation before the configured key passed. The object, `BetaGoogleManagedCMEKRegionFailed`, has an `error` string that explains why the region cannot use the key. Validation restarts when the region is sent a key again, and the same key is acceptable.